An operations lead at a design agency tracks revisions of the team's skills in a spreadsheet, under nicknames such as "spring draft" and "the good one". When it is time to remove one, nobody is sure which revision a nickname means.

The Claude API already gives each revision an unambiguous name. A Skill Version's id is its unique identifier, and it does two jobs: it addresses the version in paths, and it pins the version in references. In the Delete Skill Version endpoint, `DELETE /v1/skills/{skill_id}/versions/{version}`, that version ID goes in the `version` position. Requests carrying the `skills-2025-10-02` beta header are the exception, since they address versions by Unix epoch timestamp.

Adding a version ID column to the spreadsheet resolves the confusion. After a deletion, the response reports the deleted version's ID in `skill_version_id`, which the lead can match against the row.